**Decision guide: connecting Claude Managed Agents to your own infrastructure**

Claude Managed Agents (beta) offers distinct mechanisms for reaching MCP (Model Context Protocol) servers and for running a self-hosted environment. Choose by what you need to connect.

**Is your MCP server remote, with an HTTP endpoint?** Claude Managed Agents connects to such servers. The MCP connector is how servers get declared on an agent.

**Is your MCP server private?** Use MCP tunnels, the supported route to private MCP servers.

**Which transport should the server speak?** It should support MCP's streamable HTTP transport, so choose that for a new server. An existing server limited to SSE, the deprecated transport, is still usable, because an automatic fallback handles it.

**Does the session use a `self_hosted` environment?** In that case your integration is responsible for supplying `agent_toolset` results through `user.tool_result` events, which the SDK helpers and the CLI do automatically. Prebuilt workers exist to drive this kind of environment. They come with `ant beta:worker` CLI flags, environment variables, filesystem paths and SDK helper options.

| Need | Mechanism |
| --- | --- |
| Remote MCP tools | HTTP endpoint |
| Private MCP tools | MCP tunnels |
| SSE-only MCP server | Automatic fallback |
| Driving a `self_hosted` environment | Prebuilt workers |

Whichever way an MCP server is reached, the agent's calls to its tools are reported as `agent.mcp_tool_use` events and the results as `agent.mcp_tool_result` events.